**Q: Only the Anthropic provider reads its own credential, doesn't it?**

*Our self-hosted runner serves several teams. I figured an org admin credential in its environment is harmless, because only the Anthropic Terraform provider would look at it.*

That assumption is wrong. Provisioners, external data sources and other providers in the same Terraform configuration can all read credentials from the environment. For that reason, a long-lived Anthropic organization admin credential shouldn't be kept on a shared runner. If automation needs to manage organization resources on the Claude API, use a Workload Identity Federation profile whose rule grants `org:admin` and targets a service account with `organization_role` set to `admin`. For occasional manual changes, an organization admin can sign in at a terminal with `ant auth login --profile admin --scope org:admin`.